The **Sign-up in progress** banner on Claude Platform on AWS is static: it has no progress bar and stays up for the few minutes that AWS needs to provision your account. Two other messages can follow later. "Signed in as a different account" may appear after you follow the setup link; click **Log out and continue**, and the page reauthenticates you with the email address you entered. "Not found" might flash briefly during the sign-in redirect, and you can dismiss it.